# Code review: a personal Claude Code settings file in a pull request

A pull request on `acme-app/` adds this file at `.claude/settings.local.json`:

```json
{
  "model": "claude-opus-5-5"
}
```

**Reviewer:** Please remove this file from the commit. In Claude Code, `.claude/settings.local.json` is the project local settings file. It is meant to affect only you, in this one project, for personal overrides and for trying a setting out before you share it.

**Author:** I thought Claude Code kept that file out of git. Why did it show up?

**Reviewer:** It does so when it writes the file. The first time Claude Code writes `.claude/settings.local.json`, it adds the file to your global git excludes, and the file stays out of your commits. That write happens when you grant a standing approval on a permission prompt, such as answering "Yes, and don't ask again" for a Bash command. Did you create this one in an editor?

**Author:** Yes, by hand.

**Reviewer:** A hand-made file has to be ignored by hand. Add this line to `.gitignore`:

```
.claude/settings.local.json
```

**Author:** Where would it go if the whole team wanted a setting I tested there?

**Reviewer:** Into `.claude/settings.json`, the shared project file, which affects everyone working in the folder that contains it. Team permissions, hooks, plugins and the project's environment variables go there, and that file should be committed, because clones and cloud sessions get it only through version control. If you simply prefer this model in all your projects, put the key in `~/.claude/settings.json`. You can write that user file yourself, and Claude Code also writes it when you save a user setting like the theme.